Priya runs platform security at a logistics firm. She keeps a spreadsheet where teammates are supposed to note each time someone adds, edits, tests or removes an encryption key setup for Claude, and half the rows are missing.

The Compliance API activity feed in the Claude API already records these events. It has four activity types for CMEK external key configs, which are configurations for keys backed by a KMS provider: `org_external_key_created`, `org_external_key_updated`, `org_external_key_validated` and `org_external_key_deleted`. She can request all four together:

```http
GET /v1/compliance/activities?activity_types[]=org_external_key_created&activity_types[]=org_external_key_updated&activity_types[]=org_external_key_validated&activity_types[]=org_external_key_deleted
```

Every one of them carries `external_key_id`, a string holding the config's tagged ID. Grouping results on that field gives her one history per key config. She keeps paging until `has_more` is `false`, since a page can hold fewer than `limit` activities while more remain.